**Q: Our UI lets people skip Claude's clarifying questions. How do we report that in the TypeScript Agent SDK so a skip isn't later mistaken for a real reply?**

There are two parts when a user skips a question from the built-in `AskUserQuestion` tool. Describe the skip in the `answers` field, with text such as "The user skipped this question". Then, to tell a skip from an answer in the `tool_use_result` field, set `unanswered` on the skipped question's entry in `updatedInput.annotations`.

The second part has a condition. Set `unanswered` only when `SDKSystemMessage.capabilities` lists `ask_user_question_unanswered_v1`. If that capability isn't listed, leave the field out and rely on the description in `answers`.